Before adding anything new to her team's Claude setup, an office administrator wants to know exactly which actions it exposes, so she can tell colleagues what they can ask for when ordering printed material.

The Print.com connector for Claude, from Print.com BV, provides eight tools, the named operations that Claude uses to work with the Print.com platform:

```
get_orders
get_product_accessories
get_product_info
get_product_presets
get_product_price
get_product_share_url
get_shipping_possibilities
list_products
```

These line up with the features Print.com describes: browsing the catalogue and product details, ready-made presets, accessories, real-time prices, shipping options, shareable product links, and order details and history. She can pass that list on, and her colleagues reach the features through ordinary conversation with Claude.